**Troubleshooting: installing the instrument-data-to-allotrope skill**

The `instrument-data-to-allotrope` skill lets Claude convert raw laboratory instrument files into Allotrope Simple Model (ASM) JSON or flattened 2D CSV. The entries below cover installation problems in Claude.ai and Claude Code.

**Claude.ai shows no skills, or no Add option.**
An individual user normally downloads the skill's ZIP file, opens skills in Claude, selects Add, chooses the upload option and picks the ZIP. If skills or Add is missing, search Settings for "Code execution" and confirm that it is on. On a Team or Enterprise plan, contact your team admin.

**You are the Organization Owner and need to check the organization's setup.**
On a Team or Enterprise plan, open Organization settings, search for "Skills" and click the first result. Confirm that the skills switch and the code execution switch are both on. This check belongs before the upload of the skill for the organization.

**You are unsure whether Claude Code picked up the skill.**
Start Claude Code and run this command:

```
/skills
```

Look for `instrument-data-to-allotrope` in the list.

**The skill is not in the Claude Code list.**
Compare your files with the expected layout. The ZIP should be unzipped on your own computer into a new folder named `instrument-data-to-allotrope` inside `~/.claude/skills/`, which puts the skill's `SKILL.md` file at this path:

```
~/.claude/skills/instrument-data-to-allotrope/SKILL.md
```

Check the folder name and the location of `SKILL.md` against that path, then start Claude Code and run `/skills` once more.